"Where do I download last week's screen captures from Anthropic?" asks the developer of a furniture workshop's cabinet-design bot. He wants the images for a how-to guide and saved none of them while Claude was operating the design program.

He won't find them at Anthropic. The computer use tool on Claude Platform (`computer_toolset_20260801`) is client-side: his application takes each screenshot when Claude calls the `screenshot` member tool. Screenshots and files are captured and stored in the developer's environment, not by Anthropic. To have images for the guide, his handler should save a copy whenever it runs a `screenshot` call, before returning the `tool_result` block.

On zero data retention (ZDR), the computer use tool's status is eligible. There is one condition: restrictions apply to the models designated as Covered Models.